Two colleagues at an insurance company want different things from their data catalog. Devon, who writes claims reports, would like to ask for data in ordinary sentences. Priya, a data steward, prefers precise keywords and also needs to see how one asset connects to another.

The Informatica Catalog Discovery MCP server covers both styles, according to its listing in the Claude marketplace. The listing says that AI agents can search the Cloud Data Governance and Catalog (CDGC) catalog using either natural language or structured keyword queries. It names two further abilities: agents can retrieve comprehensive asset metadata, and they can understand relationships between data assets. By that description, an agent working for Devon could search in plain language, while one working for Priya could search by keyword, pull an asset's metadata and look at how it relates to other assets.